**`file_upload` in the SDK browser toolset: a switch plus a file policy**

`file_upload` is the browser toolset member through which Claude uploads files. The toolset is in beta in the Anthropic Python and TypeScript SDKs, and this member starts disabled. Uploading requires turning it on and also passing a file policy, `BetaLocalFilePolicy` in Python or `BetaNodeFilePolicy` in TypeScript. Give that policy a single upload directory holding the task's files and nothing more. Its protection extends only to a browser that shares a filesystem with the process running the SDK. An enabled `file_upload` also needs a `confirm` callable.